The owner of a three-van plumbing company wants her cold emails to sound more impressive. She wonders whether a line about saving a similar business a lot of money would hurt anyone, since prospects rarely check such things before a call.

The outreach-composer skill in Anthropic's small-business plugin, published in the GitHub repository anthropics/knowledge-work-plugins, names this failure among its gotchas as "an invented result." Its reasoning starts with who signs the email. A sentence such as "We helped a similar company cut costs 30%" goes out under the owner's own name, so it becomes a claim the owner has to defend on the call with that prospect. If the figure is not true, the skill treats that as a real problem, not a stylistic one. For the plumber, any savings line in her email has to be one she can back up when the prospect asks.